**Why a blocked Claude API request does not change models on its own**

A developer who has seen Claude Code or the Claude apps hand a flagged request to another model might expect the Claude API to do likewise. It does not do so out of the box. For Claude Opus 5, Opus 5.5, and Opus 5.6, an API request that the safeguards block is not passed to a less capable model until the customer has set up fallbacks. The feature that starts enabled in the apps and Claude Code but starts inactive on the API is automatic model switching.